**Self-test: Anthropic Python SDK releases, October and November 2026**

Answer each item before reading the explanation.

**1. Which release added `claude-fable-5-2` and `claude-mythos-5-2`?**
Version 2.7.0, dated 2026-11-09. That release also brought parent organization filtering and grouping to the usage and cost reports.

**2. True or false: the older usage and cost reports were removed in 2.2.0.**
False. Version 2.2.0 (2026-10-23) marked them as legacy while adding usage and cost reports by dimension. Error codes for cost report size limits followed in 2.15.0 (2026-11-30).

**3. For which organizations were the Claude Tag endpoints added, and when?**
Claude Enterprise organizations, in version 2.3.0 (2026-10-23).

**4. A script sets `reply_mode` on a Claude Tag Slack channel. What is its minimum version?**
Version 2.8.0 (2026-11-10), which also added Claude Tag metrics to the analytics summaries and users reports.

**5. What does Update Bundle do?**
It sets a Claude Tag Bundle's instructions. Version 2.9.0 (2026-11-16) added it and began returning instructions on the Bundle.

**6. Of these three Admin API additions, which was in beta: workspace rate-limit updates, Claude Code managed settings, or External Storage?**
External Storage, which version 2.13.0 (2026-11-23) added to the Admin API beta. Workspace rate-limit updates came in 1.16.0 (2026-10-20), and Claude Code managed settings in 2.11.0 (2026-11-19).